**A Claude refund that needs no request**

One kind of Claude refund arrives without anyone filing for it. It is prorated to cover the part of the billing period left unused on an individual Pro, Max, or Ultra subscription, which is cancelled for you, and prepaid usage credits on that individual account are returned too. App Store subscribers aren't covered: they cancel their iOS subscription first and ask Apple for any refund. For other subscribers, the trigger is upgrading to the Claude Team plan.